"The repo as the source of truth" is one of the configurations in Claude Academy's AI-native SDLC playbook for fitting Markdown artifacts such as `spec.md` and `plan.md` around legacy systems. The Markdown artifacts are the authoritative record, and the legacy system references files within commits. For engineering-led organizations it can be one of the cleanest options, because all records live in one tool with one timestamp authority.